An online furniture retailer plans to generate thousands of product descriptions overnight with Claude Sonnet 5. The developer's cost spreadsheet holds only the base rates, $2 per million input tokens and $10 per million output tokens, and she suspects that bulk submission and repeated prompt text are billed differently.

They are, and the Claude Platform Pricing page at https://platform.claude.com/docs/en/about-claude/pricing carries the full price list, batch discounts and prompt caching rates included. For Claude Sonnet 5, requests sent through the Batch API get a 50% discount on input and output. Prompt caching has separate rates on this model: $2.50 per million tokens for a 5-minute cache write, $4 for a 1-hour cache write, and $0.20 for a cache read. Because the price of a cache read differs by model, she should look up each model she compares.